**Seeing that a Managed Agents agent is still working through extended thinking**

A client that wants evidence of progress while the agent uses extended thinking can watch a Claude Managed Agents (beta) session for one small event. It holds no thinking text: an `id`, a `processed_at` timestamp and its `type` are all it contains, so it signals progress without carrying content. That type is `agent.thinking`, and the event list can be filtered to it:

```
GET /v1/sessions/{session_id}/events?types[]=agent.thinking
```